`/commercial-legal:cold-start-interview` is the command that invokes the setup interview skill of the commercial-legal plugin in Anthropic's anthropics/claude-for-legal repository. It accepts three flags. `--redo` re-runs the interview on a plugin that is already configured, `--check-integrations` re-probes integrations only, and `--side sales|purchasing` re-runs only the playbook section for one side.

```
/commercial-legal:cold-start-interview
```

```
/commercial-legal:cold-start-interview --redo
```